Someone maintaining a bike-shop booking assistant hears that Claude Haiku 4.5 discards earlier reasoning when a customer sends a new message. Fearing that calendar lookups vanish too, he starts repeating past tool output in every new user message sent to the Claude API.

The duplication adds nothing. Claude Haiku 4.5 by default keeps only the current turn's thinking blocks, the blocks that hold Claude's reasoning, and a user message that isn't a tool result strips the earlier ones. Thinking blocks are all that gets removed. The assistant's `tool_use` calls and text replies stay, as do the `tool_result` blocks and text in user messages. Cache breakpoints, the markers for prompt caching, also remain in place. An earlier assistant message changes like this:

```text
As sent:      Assistant: [thinking 1] [tool_use]
As processed: Assistant: [tool_use]
```

He can send the history normally, and the calendar results remain available to the model.